The kind of interface guides what a Claude API application should stream while the model thinks. A chat UI fits a readable summary of the thinking. An agent UI fits short progress notes between tool calls, which only some models write. An application that wants a chance at earlier final text can stream nothing readable at all. All three behaviors are selected in one place, the `display` field on the thinking configuration.